Given only an ID such as `"file_011CNha8iCJcU1wXNR6q4V8w"`, C# code can fetch a file's content from the Claude Files API in two moves. The first passes the ID string and receives an `HttpResponse`. The second picks a reader on that response: `ReadAsString()` when text is wanted, `ReadAsStream()` when a stream is.

```csharp
using var response = await client.Files.Download("file_011CNha8iCJcU1wXNR6q4V8w");
await using Stream content = await response.ReadAsStream();
```

The method behind the first move is `client.Files.Download`, available with no beta header in Anthropic C# SDK 12.41.0 or later.